Column-aligned price lists are how a farmers' market publishes each stall's goods. The developer's helper collapses repeated spaces in Claude's search text "to tidy it up", and afterward the edits stop finding their target.

Claude's text editor tool (`str_replace_based_edit_tool` on the Messages API) makes precise edits with the `str_replace` command, and that command depends on an exact match. The text in `old_str` has to equal the file's text character for character, whitespace and indentation included. The text in `new_str` goes in its place.

```json
{
  "command": "str_replace",
  "path": "stall_7.txt",
  "old_str": "  Honey, 500 g      6.50",
  "new_str": "  Honey, 500 g      7.00"
}
```

Here the two leading spaces and the gap before the price belong to the match. The application performs the replacement, so it should use both strings untouched.